**Pre-launch checklist: turning on Resumable Messages on a cloud platform**

Run through these items before you ship a feature that depends on Resumable Messages, which continue a paused assistant turn in a later Messages API request by means of a resumption token.

- [ ] **The team knows it is a beta.** Amazon Bedrock, Amazon Bedrock (bedrock-runtime), Claude Platform on AWS and Microsoft Foundry (hosted on Azure) all offer the feature with beta status.
- [ ] **The beta header is on the request.** A beta header gives access to experimental features and new model capabilities ahead of their arrival in the standard API. Resumable Messages require this one:

  ```
  anthropic-beta: resumption-2026-10-08
  ```
- [ ] **The model was checked against this platform's own list.** The four platforms support different sets of models, so a match on one proves nothing about another.
- [ ] **The deployment isn't Bedrock in AWS GovCloud.** Resumable Messages are unavailable there, on Amazon Bedrock and on bedrock-runtime alike.
- [ ] **On bedrock-runtime, the code path is InvokeModel.** An application built on Converse can't use the beta. Search the code for Converse calls that produce long responses, and plan to send those through InvokeModel.
- [ ] **Data handling is described accurately.** Resumable Messages are eligible for zero data retention (ZDR), yet whatever data retention requirements your model has stay in force. Message threads and Message Batches aren't ZDR-eligible, whether or not they use Resumable Messages.

One more expectation to set with testers: the feature is meant for long responses, and a short response might not receive a resumption token.